**The "@" test for MCP resource reading**

Typing "@" followed by a resource name is the way to verify resource reading in the Claude Academy example application for the Model Context Protocol (MCP). Resources are data that an MCP server exposes for use in prompts. With a working implementation, an autocomplete list of available resources should appear. Selecting an entry from the list includes that resource's contents directly in the prompt.